**Q: Why bother restricting tools per subagent? What does that actually buy me?**

The Claude Cookbook's sales-proposal example for Claude Managed Agents gives two benefits of scoping tools per role, which means giving each specialist subagent only the tools its job needs.

First, it keeps the pricing specialist from pulling a competitor's number off the web. That agent is meant to build its options from the internal rules file and the prospect's seat count.

Second, it keeps the full case-study library out of the coordinator's context. The case-study picker reads the library and reports only its two best matches to the coordinator, the agent that sequences the team and writes the proposal.

Such teams are built with the `multiagent` config, which is part of the Managed Agents beta.